# The exception hierarchy of the Python Agent SDK

The Python Agent SDK (`claude-agent-sdk`) drives Claude Code through its CLI process, and its exceptions describe the ways that arrangement can break. All of them descend from `ClaudeSDKError`, the base class for every SDK error.

```text
ClaudeSDKError
├── CLIConnectionError
│   └── CLINotFoundError
├── ProcessError
│   └── ResultError
└── CLIJSONDecodeError
```

**Connection failures.** `CLIConnectionError` means the SDK failed to connect to Claude Code. Its subclass `CLINotFoundError` covers the case in which the Claude Code CLI is not installed or cannot be found.

**Process failures.** `ProcessError` means the Claude Code process itself failed. Two attributes describe the failure: `exit_code`, typed `int | None`, and `stderr`, typed `str | None`. Code that logs them has to allow for `None`.

**Error results.** `ResultError` is a narrower kind of process failure. The SDK raises it when the process exits because the run finished with an error result message, for example after a turn-limit error or an API error. It needs Python Agent SDK 0.2.140 or later. Since its parent class is `ProcessError`, a handler written as `except ProcessError` catches it without any change.

**Decoding failures.** `CLIJSONDecodeError` has two triggers. One is JSON that fails to parse. The other is a single message from the CLI that is longer than `max_buffer_size`. The exception keeps the line that failed to parse in `line` and the underlying JSON decode exception in `original_error`.

A single `except ClaudeSDKError` clause catches every class in the tree, while the three direct subclasses separate connection, process and decoding problems.